**How many events does a gated custom tool call need?**

Two, if the call is approved. In Claude Managed Agents (beta), you first send `{"type": "user.tool_confirmation", "tool_use_id": event.id, "result": "allow"}`, where `event` is the `agent.custom_tool_use` event. Next you execute the tool in your own system and return its output in a `user.custom_tool_result`. A denied call gets no execution and no result from you, because the server replies to it itself. This ordering applies to custom tool calls whose `evaluated_permission` reads `ask`.